**Workspaces and Workload Identity Federation for vaults**

Workspaces determine who can use vaults in Claude Managed Agents (beta): whoever can start sessions in a workspace can reference the vaults that store its secrets. Keep vaults for workloads with different trust levels in separate workspaces, and limit each workload to one. Where you can, use a Workload Identity Federation rule enabled only in that workspace. It gives your application short-lived Claude API access tokens, so there is no long-lived Claude API key to leak. Otherwise, use an API key scoped to the workspace.